**Showing your own video in the Zoom Video SDK Windows example**

Displaying the local participant's video requires a session and a local user object. The Zoom plugin's Windows rendering example fetches them with `getSessionInfo()` and `getMyself()`, and stops early when either is missing. An existing self window is reused, and a new one is made only if there is none. The local canvas is subscribed to that window, and `UpdateLayout()` runs last.

```cpp
m_selfCanvas = myself->GetVideoCanvas();
if (m_selfCanvas) {
    ZoomVideoSDKErrors err = m_selfCanvas->subscribeWithView(
        m_selfVideoWindow,
        ZoomVideoSDKVideoAspect_PanAndScan,
        ZoomVideoSDKResolution_Auto
    );
```

All of these steps belong to `VideoCanvasManager::SubscribeToSelf()`.